# Reference: choosing a model per background session in Claude Code

Background sessions in Claude Code don't have to share a model; each can run on a different one. The methods below differ in where you use them and what they affect beyond the session. Agent view is the `claude agents` screen (research preview), and its dispatch input is where you type new tasks.

| Method | Where | What to watch |
| :- | :- | :- |
| `/model <name>` before a prompt | Dispatch input | Applies to sessions dispatched afterward |
| `--model` with `claude --bg` | Shell | Overrides the model for that one session |
| `/model` after attaching | Inside a running session | Saves as your default unless you press `s` in the picker |
| Subagent with `model` in its frontmatter | Dispatch input | Not used while another model choice applies |

**Alternating in the dispatch input.** These four entries start one session on Opus and the next on Sonnet:

```text
/model opus
refactor auth
/model sonnet
run the test suite
```

**Switching after attaching.** Attaching opens the full conversation. A picker selection or a typed `/model <name>` there becomes your default for new sessions. Pressing `s` in the picker makes the switch session-only, and that switch persists if the session is respawned.

**Dispatching a subagent.** Start the prompt with the subagent's name or mention `@name`. Two things prevent its `model` from being used. One is an active `/model` choice in the dispatch input, cleared with `/model default`. The other is launching with `claude agents --model`, fixed by running `claude agents` without `--model`.